**Claude Admin API project tags: 404 on one project only, other projects work. Permissions problem?**

Look at the ID first. In the project tags beta of the Claude Admin API (beta header `ce-project-tags-2026-10-09`), a `404` on a request for one specific project or tag key means that the API can't find that project or tag key. A key that lacks the scope a request needs produces a `403` error instead.

Compare the project ID or tag key ID in the failing request with the one you intended to send. One exception applies: a project created moments ago can return `404` for a short time, and that request is worth sending again.